**My deployment auto-paused after a failed run, and now `ant apply` won't run**

*Nobody touched anything. Should I add `--force` permanently, and will that restart it?*

No on both counts. `ant apply`, the `ant` CLI command that manages Claude API resources from files, treats a deployment being paused or unpaused as an edit made outside your files. The automatic pause following a failed run qualifies, which explains the refusal.

Passing `--force` gets you past it, but the deployment remains paused afterward. The flag also overwrites whatever other outside changes exist. First confirm that nobody else modified your resources, then use `--force` for that single apply and leave it out of later runs.